Filtering rate limits works as before on API version `2026-10-21` of Anthropic's Admin API, but reading the results does not. A caller listing organization or workspace rate limits can leave the `group_type` query parameter alone and must update only the parsing, because the top-level field of that name is missing from responses with no error raised. This also applies after setting a workspace's limits. The value is found inside the `group` object, as `group.type`.